**Keys stripped from `settings.json` on a TypeScript session store resume**

`enabledPlugins`, `extraKnownMarketplaces`, its `additionalMarketplaces` alias, and any `CLAUDE_CONFIG_DIR` in the file's `env` block are removed from the copy of your user `settings.json` that the TypeScript Claude Agent SDK makes when resuming from a `SessionStore` (an external transcript mirror). The copy goes into the temporary config directory used for that run, and these keys misbehave there. Before Agent SDK v0.3.232, the SDK didn't strip the `additionalMarketplaces` alias.